Preserved records and search terms in request URLs are two kinds of data that customer-managed encryption keys (CMEK) on Claude Enterprise don't cover. Anthropic can preserve specific records in three narrow cases, and those records aren't encrypted with the organization's key. Separately, some searches send the typed terms in the request URL, so the terms might be recorded in logs outside that key.